**Q: What makes Claude Code start using one of my plugin's skills?**

The skill's description is the trigger. According to the plugin-structure skill in Anthropic's plugin-dev plugin, Claude Code autonomously activates a plugin's skills when the task context matches the description. That text is the `description` field in the YAML frontmatter of the skill's `SKILL.md` file, and it states when to use the skill. The plugin-structure skill illustrates this itself. Its description begins "This skill should be used when the user asks to" and goes on to list requests such as "create a plugin", "scaffold a plugin" and "set up plugin.json".